An Enterprise Admin Console deployment, in which Anthropic hosts the Claude Desktop 3P configuration, has two basic device requirements to meet before the first user signs in. Devices must run the latest Claude Desktop release on macOS, Windows, or Linux, with Linux in beta. They must also be able to reach the required hosts, such as `api.anthropic.com`.